Email Campaigns & Newsletters - Poptin is a plugin listed in the Claude marketplace on claude.com. It lets a user work with email marketing campaigns in Poptin from Claude. According to its listing, the plugin can draft campaigns and analyze them, send test emails, and send, schedule, pause, resume, or delete campaigns. Its marketplace page has an "Add to Claude" link for adding it.